**Q: With the SDK's classes for browser and computer use, which parts do I implement and which does the SDK handle? TypeScript, if it matters.**

TypeScript SDK 0.132.0 and Python SDK 1.12.0 added these classes in beta on October 7, 2026, for the browser use tool and the computer use tool.

You subclass one of the classes and write one method per tool, against your own browser or desktop automation. The automation itself remains yours to supply.

The SDK runs three things: the tool loop, the URL and file policies that you set for the browser, and your approval callback. You still define those policies and write that callback, but the SDK is what applies and invokes them.